`max_items` is an optional number argument of the `anthropic_rbac_role_permissions` data source in the public-beta Anthropic Terraform provider. It sets the maximum number of items to fetch when the data source reads an RBAC Role's permissions. When `max_items` is unset, or is set to 0, the data source fetches all items.

```hcl
data "anthropic_rbac_role_permissions" "example" {
  rbac_role_id = "<ID of the RBAC Role>"
  max_items    = 0
}
```